# Troubleshooting titled multi-select fields in MCP elicitation

These entries concern Model Context Protocol (MCP) code written against SEP-1330, created on 2025-08-11. In elicitation a client shows the user a choice and returns the answer to the server; a titled multi-select is a field with labelled options of which several can be picked. The proposal is Final and historical, so the current specification settles any disagreement.

**The example does not match the TypeScript type.** Compare the keyword inside `items`. `TitledMultiSelectEnumSchema` has `type: "array"`, optional `title`, `description`, `minItems` and `maxItems`, and this list, in which `const` is the value and `title` is the display name:

```typescript
items: {
  oneOf: Array<{
    const: string;
    title: string;
  }>;
};
```

The proposal's own JSON example has `anyOf` in that place:

```json
{
  "type": "array",
  "minItems": 1,
  "maxItems": 3,
  "items": {
    "anyOf": [
      { "const": "#FF0000", "title": "Red" },
      { "const": "#00FF00", "title": "Green" },
      { "const": "#0000FF", "title": "Blue" }
    ]
  },
  "default": ["Green"]
}
```

The example's `default` is also `["Green"]`, which is one of the titles and not one of the `const` values.

**The result type has no room for an array.** The code may carry the older definition of `ElicitResult`, which permitted primitive types only. SEP-1330 widened it: `action` is `"accept" | "decline" | "cancel"`, and `content` is `content?: { [key: string]: string | number | boolean | string[] }`. The `string[]` member is the addition that carries multi-select answers.

**The schema states no limit on the number of picks.** Look for `minItems` and `maxItems`. They are optional numbers that set the fewest and the most items the user may choose; in the example above they are 1 and 3.